To open a shared, real-time app session in a Zoom meeting and show the app's screen as well, the host makes one awaited call with the option `shareScreen: true`. Keeping track of later collaborate state changes takes an event listener on `onCollaborateChange`. The Zoom plugin's Collaborate mode guide for the Zoom Apps SDK shows both steps, and the call that begins the session is `zoomSdk.startCollaborate`:

```javascript
// Host starts collaborate mode
await zoomSdk.startCollaborate({
  shareScreen: true
});

// Listen for collaborate state changes
zoomSdk.addEventListener('onCollaborateChange', (event) => {
  console.log('Collaborate state changed:', event);
});
```